Write access to a plant's system is granted only when two things are true: the write is genuinely required, and someone has approved it for a need that is stated and current. A hope that it "might be useful later" does not count, so the default for any connector is read-only. This principle of the narrowest scope that does the job opens the credentials guidance of the custom-connector skill, part of Anthropic's Claude for Manufacturing plugin in the claude-plugins-official repository.